# Questions about the Compliance API Delete file endpoint

**Can I get a file back after deleting it?**
No. Calling `DELETE /v1/compliance/apps/chats/files/{claude_file_id}` in the Claude API's Compliance API erases that specific file permanently. It is a destructive operation that cannot be undone.

**What does a complete request look like?**
With the file's ID in `CLAUDE_FILE_ID` and your key in `ANTHROPIC_COMPLIANCE_API_KEY`, this curl command irreversibly deletes the file:

```bash
curl https://api.anthropic.com/v1/compliance/apps/chats/files/$CLAUDE_FILE_ID \
    -X DELETE \
    -H 'anthropic-version: 2026-10-21' \
    -H "Authorization: Bearer $ANTHROPIC_COMPLIANCE_API_KEY"
```

**That command has no `x-api-key` header. Is something missing?**
Nothing is missing. For this endpoint `x-api-key` is an optional string, and the command authenticates with `Authorization: Bearer $ANTHROPIC_COMPLIANCE_API_KEY` in its place.

**Should I keep the `anthropic-version` header?**
Keep it. Of the endpoint's two listed headers, only `x-api-key` is marked optional, while `anthropic-version` is a string with no such marking. The command above sends `anthropic-version: 2026-10-21`.

**How do I tell which file was removed?**
Read `claude_file_id` in the JSON response. That string is the ID of the file that was deleted.

**The response shows the same ID twice. Which field should my code use?**
Use `claude_file_id`. The other field, `id`, is deprecated and always carries an identical value, so reading it gives no extra information.